**First time doing OpenID Connect. Can I just decode the ID token from signing in with Claude and read the user out of it? What values should I expect?**

Validate it before relying on anything inside. The ID token is a signed JWT, and decoding alone doesn't check the signature. For signing in with Claude, which is in beta, expect these values:

- `iss`, the issuer, is `https://identity.anthropic.com/users`.
- `aud`, the audience, is your app's client ID.
- `iat` is the issue time and `exp` the expiry time, which falls 10 minutes after issue.

That 10-minute lifetime is separate from the access token's 1 hour. Also plan for two shapes of token: one returned by a refresh has fewer claims than one from a sign-in, lacking `nonce`, `auth_time`, `email_verified` and `amr`.